**asset-comps: baseline data for every competitor**

In its Research phase, the asset-comps skill from Anthropic's anthropics/life-sciences repository collects two items for all competitors, whatever their threat level: a detailed mechanism of action, and the development stage and timeline. For Level 3–4 competitors, which are the early-stage ones, the skill asks for only two further things: mechanism differentiation, and a key differentiator if one is notable.